Mei leads three small development groups at an insurance software firm. One writes its services in C#, another builds web tools in TypeScript, and the data group works in Python. All of them ship through Azure. She wonders whether adding an AI model means that some of them must switch languages or learn a new way to deploy.

Claude in Microsoft Foundry covers all three languages. Developers can deploy Claude, Anthropic's AI models, through the Azure tools and workflows they already use, with Python, TypeScript and C# SDKs and more. An SDK, or software development kit, is a library for working with a service from a particular programming language. Each of Mei's groups can pick the SDK matching its language and keep its Azure workflow. Anthropic labels this benefit "Familiar workflows."